An infrastructure engineer writes a C# provisioning script that sets up the connection to his team's tool server. His first draft creates the connection, discards the response, and plans to look up the secret value in a later step.

He is working with the MCP tunnels beta, where MCP stands for Model Context Protocol, and the order of steps matters. Version 12.52.0 (2026-09-30) of the Anthropic C# SDK returned the one-time relay `token` in the response that creates a tunnel. His script should therefore read the `token` from that create response and save it at that point. The same release added a `transport` object to `Tunnel`. That object is read-only, so the script can inspect it but does not set it. MCP tunnels was a beta feature in this release.